**What to add to a Claude financial prompt when accuracy is critical**

Some financial analyses leave little room for a wrong number. In those cases, write your prompt so that Claude reports the origin of the data along with the data itself. The condition that triggers this habit is that accuracy is critical, and the thing to ask Claude for is source citations.